**`allowLocalBinding` in the TypeScript Agent SDK**

`allowLocalBinding` is a boolean field of `SandboxNetworkConfig`, which goes in the `network` field of the `sandbox` option of `query()` in the TypeScript Agent SDK. On macOS, it allows processes such as dev servers to listen on ports and to connect to localhost. The default is `false`. Like the other network settings, it applies to sandboxed Bash commands when the sandbox is enabled.

```typescript
options: {
  sandbox: { enabled: true, network: { allowLocalBinding: true } }
}
```